**`desktop_claude_ai_import`**

`desktop_claude_ai_import` is a telemetry event in Claude Desktop on 3P, the desktop app on a third-party cloud provider. It is logged every time a user imports claude.ai history. Because it is an info-level event, it arrives only when `otlpDesktopLogLevel` is set to `info`. One person can import more than once, so an admin measuring migration progress from Claude Enterprise should count distinct users instead of raw events.